A food truck owner sells only in person and has no online shop linked to Claude. His approved plan calls for social posts about a new menu, and he wonders where the pictures will come from. The canva-creator skill in Anthropic's small-business plugin checks brand assets in its pre-flight step, before the posting calendar is built.

With a connected Shopify or Square storefront, Claude would read product image URLs from the store as its starting photo inventory. With no storefront, that list is unavailable, so the skill tells Claude to confirm one of two things: the path to product photos on disk, or that the brand kit is live in Canva. The food truck owner can answer by giving the location of his menu photos on his computer.